**I'm new to Zoom Virtual Agent and need to get it into our Android app. Where does the setup even begin?**

It begins with a WebView. The `virtual-agent/android` skill in the partner-built Zoom plugin, part of Anthropic's knowledge-work-plugins repository, lays out an integration model, and these are its first two items:

1. Host the campaign URL in an Android WebView, which is the component that shows web content inside your app.
2. Inject runtime context through `window.zoomCampaignSdkConfig`.

In other words, your app loads the campaign page and supplies context to it through that object on `window`. The skill's model then continues with registering a JavaScript bridge and applying a URL policy, but hosting the URL and injecting the config are listed first.